**Does the service account behind a federation rule have to belong to the workspace the token is issued for? Our older rule never seemed to care.**

That depends on how the Claude API federation rule is enabled. For rules enabled through `workspace_ids` or `applies_to_all_workspaces`, the target service account must be a member of the workspace that the minted OAuth token is scoped to. The default workspace is the easy case, because the service account is implicitly a member of it. Rules that carry only the legacy `workspace_id` binding do not enforce the membership requirement, which would explain your older rule if it uses that binding alone. A rule using `workspace_ids` or `applies_to_all_workspaces` does enforce it.